**Keeping the shell from expanding variables in an `ant` request body**

A multiline Claude API request body can be written right below the `ant` command that sends it, with the shell prevented from substituting variables in the text.

```bash
ant beta:agents create <<'YAML'
name: Research Agent
model: claude-opus-5-6
system: |
  You are a research assistant. Cite sources for every claim.
tools:
  - type: agent_toolset_20260401
YAML
```

The lines holding `name`, `model`, `system` and `tools` reach this beta agents command on stdin. The technique is a heredoc, and the quotes around its delimiter are what switch expansion off.